Replacing a script-driven Claude Code hook with one that an LLM evaluates from a prompt takes seven steps. The author first finds what the script validates and rewrites its hard-coded patterns as natural language criteria. Testing follows, using edge cases the old hook failed to catch, along with a check that the LLM grasps the intent. The last three steps are choosing a suitable timeout, describing the new hook in the README, and deleting or archiving the old script files. This sequence is the Migration Checklist of the hook-development skill in Anthropic's plugin-dev toolkit, in the anthropics/claude-plugins-official repository.